A lab-notebook assistant logs a preview of each reply by reading the first content block, and the preview sometimes has no text. Those are the turns on which an MCP server was queried for its tools.

Under the beta `mcp-client-2026-09-15` (Claude API and Claude Models on Google Cloud, Anthropic managed), a response for which the API fetched tool lists begins with one `mcp_tool_listing` block for each server fetched. Two servers fetched means two such blocks, so skipping a fixed single index is not enough. Filter by type, as in this Python over the parsed JSON response:

```python
content = response["content"]
visible = [b for b in content if b["type"] != "mcp_tool_listing"]
messages.append({"role": "assistant", "content": content})
```

The filtered list serves only the preview. The history receives the assistant message as it came, with the listing blocks included.